# Decision guide: what to put in your message to Claude, by task

Claude plans differ in how many messages you can send, and planning a conversation reduces the back-and-forth that uses them up. In the Claude apps, the right preparation depends on the kind of work. Each of the three tasks below has something to establish at the outset and something to send in one piece.

| Task | Establish at the outset | Send in one message |
|---|---|---|
| Coding | Complete context about your coding environment | The entire relevant code snippets, for reviews or debugging |
| Writing | Requirements, target audience and key points, outlined comprehensively | The entire text to be edited |
| Research and analysis | A clearly defined research question and focus areas | All relevant data, well structured |

**Is your problem a bug or a code review?** Your initial message should explain the environment fully, and the snippets that matter should travel together so that Claude isn't working from fragments.

**Are you drafting or revising prose?** Tell Claude what the piece must do, who will read it and which points it has to make. When you want edits, paste the text whole. Splitting it across several messages uses more of your allocation.

**Do you need an analysis?** Open with the question you want answered and the areas to concentrate on, then supply the data in one organized message.

**Do you have several related tasks?** Group them in a single message as well, the way you would send a set of math problems together.

Message length is itself a factor in usage limits, so aim for messages that are complete and also concise.